`IMeetingService`, in the Zoom Meeting SDK for Linux, gives access to five feature controllers, each through its own getter that returns a pointer. The Linux reference in the partner-built Zoom plugin (`anthropics/knowledge-work-plugins`) lists them for video, audio, recording, participants and chat:

```
GetMeetingVideoController()         -> IMeetingVideoController*
GetMeetingAudioController()         -> IMeetingAudioController*
GetMeetingRecordingController()     -> IMeetingRecordingController*
GetMeetingParticipantsController()  -> IMeetingParticipantsController*
GetMeetingChatController()          -> IMeetingChatController*
```

Each returned type matches the getter's name, with `Get` replaced by `I`.